Gareth is winding down the Discord bot he used to reach Claude Code during a home renovation project, and he wants the saved credential off his machine.

The Discord plugin in Anthropic's `claude-plugins-official` repository handles this through its `configure` skill, which takes `clear` as an argument:

```
/discord:configure clear
```

The token lives in `~/.claude/channels/discord/.env` on a line beginning `DISCORD_BOT_TOKEN=`. The `clear` argument deletes that line. If it is the only line in the file, the whole file is deleted instead. Any other keys Gareth stored there stay in place, since only the token line is removed when the file holds more. The plugin's server reads `.env` once at boot, so token changes need a session restart or `/reload-plugins`.